Devon, a data engineer at an insurance brokerage, keeps receiving one-off analyses from business colleagues with a request to make them official. Each time, he ends up reconstructing the logic from scratch because there is no code he can read.

Prophecy presents Prophecy DataGPT, its plugin for Claude, as a way to change that task for data teams and IT. According to Prophecy, these teams review and approve AI-built workflows instead of rebuilding them. The workflows are backed by open code in Git, the version control system.

If his colleagues built their analyses through DataGPT, Devon's role, as Prophecy describes it, would be to review a workflow that already exists as open code and decide whether to approve it. Prophecy also says that approved workflows can be rerun on new data the same way every time, or scheduled.